**The notice `was carried into this session and not resumed`**

In a Claude Code conversation, a notice saying that a background agent `was carried into this session and not resumed` names a background subagent that isn't running in that session. Claude sees the notice and replies on its own. Read that reply first, and if the subagent's work is still needed afterward, ask Claude for it. The notice relates to background sessions and agent view, which is in research preview.